**Q: I've always `cd`'d back into the original folder before `claude --resume <session-id>`, because otherwise Claude Code can't find the session. Still necessary?**

Only on versions before v2.1.223. In those releases the lookup stopped at the current project directory and its git worktrees, so you have to resume from the directory the session last worked in.

From v2.1.223 on, Claude Code searches the current project first and then every other project on the machine for the ID you pass to `claude --resume <session-id>`. The search covers that one machine, since transcripts are stored locally. If nothing matches, Claude Code shows `No conversation found with session ID: <session-id>` and exits with code 1.